An IT engineer at a retail chain is building an offboarding script that collects a departing employee's Claude projects. She reuses the `sk-ant-admin01-...` key from the Claude Console, gets a 403 from the Compliance API, and plans to create another key on the same page.

Another key from there will fail in the same way. A Console Admin API key created on the Claude Console's Admin keys page can't hold `read:compliance_user_data`, the scope (permission) for user data such as chats, files and projects. The script needs a different key type: a Compliance Access Key (`sk-ant-api01-...`) created in claude.ai with `read:compliance_user_data` selected.

If she only wanted the Activity Feed, she could point the Admin API key at `GET /v1/compliance/activities` instead. Admin keys created while the Compliance API was not enabled lack that feed's scope.